**How to Apply Brex's Four Claude Code Practices**

As Claude Code, Anthropic's agentic coding solution, spread across the finance platform Brex, teams developed four practices that had become standard by October 2025. A team following Brex's pattern would work through these steps.

1. **Structure the context by directory.** Give each major directory of the repository its own `CLAUDE.md` file holding domain-specific context. Brex did this across its monorepo, so that new engineers could understand Mastercard integration details or banking regulations without depending on tribal knowledge, the unwritten know-how held by longer-serving staff.

2. **Automate the check on documentation.** Add checks to the CI/CD pipeline, the automated process that tests and ships code, to flag when a code change might outdate the documentation and prompt an update. Brex's Product AI team implemented such checks. Its Software Engineering Lead, Hércules Gimenes, said: "Having up-to-date documentation is something you can trust—it's so powerful."

3. **Write commands that load their own context.** Create custom commands that gather relevant information automatically. One Brex example is:

```
/submit-pr
```

   Before executing, this command fetches git status, recent changes and related PR (pull request) information.

4. **Start with discovery.** Look for answers in the code itself. Brex named this practice "Start with Discovery," and Head of Data & Analytics Sumeet Marwaha explained the thinking: "Being able to find what you need is not really stored in some staff engineer's brain anymore. It's in the codebase, accessible to everyone."